A junior developer at a university IT office is asked to wrap an existing certificate-retirement call in a small function and has to decide what arguments it takes. The call is the Claude Admin API's beta Archive Tunnel Certificate endpoint, which removes a certificate from the set Anthropic trusts for an MCP tunnel:

```
POST /v1/organizations/tunnels/{tunnel_id}/certificates/{certificate_id}/archive
```

Two path parameters fill in the URL, and both are strings. `tunnel_id` is the ID of the Tunnel, and `certificate_id` is the ID of the Tunnel Certificate. For headers, the endpoint accepts an optional `anthropic-version` string and an `anthropic-beta` header, which existing integrations set to `mcp-tunnels-2026-05-19`.

His function therefore needs two IDs. It should be treated as temporary, because the endpoint is deprecated in favor of `/v1/tunnels` on the Claude API and will be removed after a migration window.